Periodic strong-model review is a recurring practice for evals that compare models, prompts or configurations on the Claude Platform. A strong model is given the test cases, the rubric (the criteria used for grading) and a few graded transcripts to read. It is then asked where a reasonable person would disagree with the label. The review is repeated from time to time, and it is worth suggesting to an eval's owner whatever an audit of that eval has found.